**Q: How does the Enterprise Search plugin turn a loosely worded question into something each tool can search, and what if one of the tools is down?**

That work belongs to Search Strategy, one of three skills in Anthropic's Enterprise Search plugin from the knowledge-work-plugins repository. The skill handles query decomposition and source-specific translation: it breaks your natural language question into targeted searches for each source, such as chat, email or cloud storage. It also handles ambiguity in what you asked, and it falls back gracefully when sources are unavailable.

In a made-up example from the plugin's README, a question about when the team decided to switch to Postgres becomes a keyword search of two chat channels, a search for email threads with "postgres" in the subject, and a search for docs mentioning database migration.